**Does the computer use demo control my real desktop?**

*I'd love to try Anthropic's reference implementation, but I'm a little nervous about it clicking around on my laptop. Where does everything run?*

It runs inside a Docker container. The computer use reference implementation puts the entire computing environment there for security and isolation: the virtual display, the desktop environment, the applications, the tool implementations and the agent loop that relays actions and results. The desktop that Claude controls is the one drawn on that virtual display.

You can still follow along. The container has port mappings that let you view the environment and interact with it while it stays containerized.